**Why would Claude Sonnet 5.5 ask someone to confirm a message they really did send?**

It probably took the message for an attack. Claude Sonnet 5.5 is trained to resist indirect prompt injection, meaning malicious instructions that arrive through tool results and other content it reads during a task. Sometimes a genuine message typed mid-task gets treated as one.

Placement is what to check. The misread can happen when the user's words reach the model inside a `tool_result` block, or as a mid-conversation system message placed directly after a tool result. Claude Sonnet 5.5 may then tell the user that the tool result contained text posing as a message from them, and either ignore the message or ask for confirmation.